**`new BetaContentBlockParam(b.Json)`: returning a beta reply to Claude (C#)**

`new BetaContentBlockParam(b.Json)` wraps the JSON of a response block `b` as a request block in the Anthropic C# SDK. Applied to every block in `resp.Content`, where `resp` is a `BetaMessage`, it produces the content for a `BetaAssistantMessageParam` that is added to the message list for the next beta Claude API request. Thinking blocks and compaction blocks stay intact this way. `Select` and `ToList` need `using System.Linq;`.

```csharp
using System.Linq;
using Anthropic.Models.Beta.Messages;

messages.Add(new BetaAssistantMessageParam { Content = resp.Content.Select(b => new BetaContentBlockParam(b.Json)).ToList() });
```